Claude Fable 5.1, when it sends independent tool calls in separate turns of a Claude API agent loop, produces answers of the same quality as it would with parallel calls. The loss lies elsewhere. Every additional turn costs three things: tokens, a round trip, and wall-clock time. This pattern might appear in coding and computer-use loops where the task implies the next calls and the request does not name them.